**Old habit: every container of ours exports `ANTHROPIC_API_KEY`. Harmless for the service that does Linked billing through the SDK?**

It isn't harmless. For Linked billing (beta on the Claude API), SDK and CLI calls authenticate as your operator service account through federation. The federation settings live in environment variables, and `ANTHROPIC_IDENTITY_TOKEN_FILE` points to the file that holds the federation JWT. Both `ANTHROPIC_API_KEY` and `ANTHROPIC_AUTH_TOKEN` take priority over federation, so either one, if present, wins over those settings. Clear them wherever the SDK or CLI runs:

```bash
unset ANTHROPIC_API_KEY
unset ANTHROPIC_AUTH_TOKEN
```

With the federation settings in the environment, the Python SDK client needs no arguments:

```python
client = anthropic.Anthropic()
```